When an eval is too noisy to show whether a Claude API prompt change helped, start by rerunning each existing case more times, since extra repetitions cost least and stretch further under a paired design. Writing more cases comes next. After that, consider swapping pass/fail scoring for a pairwise or continuous metric. The last option is to iterate only on cases that discriminate between variants and finish with a full-set confirmation run. These four moves, ranked by cost, are the levers for an eval whose noise floor is too large.